**Why an Admin API key does not work for Claude API service accounts**

An Admin API key is the wrong credential for managing service accounts in the Claude API, whether the job is creating, listing, getting, updating or archiving one, or adding, listing or removing its workspaces. What these operations take is an OAuth access token carrying the `org:admin` scope. Running `ant auth login --scope org:admin` is one way to obtain it, and a workload identity federation rule is the other. This rule covers every endpoint under `/v1/organizations/service_accounts`, part of the beta Organization endpoints.